On a single Linux host, a developer at a veterinary clinic chain runs the containers that connect Claude to the appointment system. He has already mirrored the images into the company's own image store and is about to hunt through his files for every image address to rewrite.

For a Docker Compose deployment of the Claude Enterprise MCP tunnel stack, two variables handle the switch to a private registry. He sets `PROXY_IMAGE` and `TUNNEL_CLIENT_IMAGE` in the `.env` file so that they point at his copies.

This is the last of three steps. Before editing `.env`, he should have verified the release at the public addresses and copied it by digest with a digest-preserving tool such as `crane copy`. Each later upgrade starts with copying the new images as well.